**The Plugins page for `url` marketplaces**

The Plugins page in Claude Desktop was improved in v19.39161.1 (2026-12-17) on third-party (3P) deployments, for plugin marketplaces whose `source` is `url`. It showed all plugins at once and downloaded a plugin only when that plugin was added or installed by policy. A faulty plugin no longer hid the others. One warning came with it: an administrator who set `manifestSha256` had to update it whenever the plugin list changed, or people couldn't add plugins.